**Letting an installed GitHub CLI authenticate in self-hosted sessions**

An operator who ships the GitHub CLI in a runner image for Claude Code self-hosted environments (public beta, Team and Enterprise plans) has two jobs. First, open the network path to `api.github.com`, because this `gh` contacts GitHub without passing through Anthropic-managed git, the Anthropic git proxy. Second, supply a credential, keeping in mind that `gh` can do anything that credential permits. The recommended form is a short-lived, least-scoped `GH_TOKEN` that the wrapper script mints for each session on behalf of the person who created it. This approach doesn't reach github.com when the runner sits behind a self-hosted Agent Proxy.